# How to Restrict a User-Deletion Route to Admins in a Zoom Backend

This procedure follows the authorization-patterns reference in the partner-built `zoom-plugin` (anthropics/knowledge-work-plugins). The patterns are meant for your own Express application and do not describe how Zoom authorizes requests internally.

**1. Decide on roles.** The reference's example `ROLES` object names four, each with its own list of allowed scopes: `admin` for "Full administrative access", `manager` to "Manage meetings and view users", `user` to "Manage own meetings and recordings", and `viewer` for "View-only access".

**2. Supply the caller's role.** Your auth system has to populate `req.user.role`, since the role middleware reads it from there.

**3. Add the role middleware.** When the role is absent or not in the allowed list, it answers with HTTP 403 and reports `your_role` as `'none'` if no role was found. Otherwise it calls `next()`.

```javascript
function requireRole(allowedRoles) {
  return (req, res, next) => {
    const userRole = req.user?.role;
    if (!userRole || !allowedRoles.includes(userRole)) {
      return res.status(403).json({
        error: 'forbidden',
        message: 'Insufficient role permissions',
        required_roles: allowedRoles,
        your_role: userRole || 'none'
      });
    }
    next();
  };
}
```

**4. Stack a scope check after it.** A scope is a permission granted to the Zoom OAuth token. The reference's `requireScopes(requiredScopes)` middleware reads the bearer token and returns 403 with `error: 'insufficient_scope'` when a required scope is missing. Place both checks on the route:

```javascript
app.delete('/api/users/:id',
  requireRole(['admin']),
  requireScopes(['user:write:admin']),
  async (req, res) => {
    // Only admins can delete users
    await deleteUser(req.params.id);
    res.json({ success: true });
  }
);
```

The handler runs only when the caller's role is `admin` and the token also carries `user:write:admin`. A `manager` is stopped by the first check, and an admin whose token lacks the scope is stopped by the second.